**Opened my Zoom bot's webhook URL in a browser and it says "Cannot GET /webhook". That's harmless, right?**

Right, it's normal. The Team Chat webhook guide in the Zoom plugin (anthropics/knowledge-work-plugins) explains that a browser sends a GET request, while the webhook expects POST, which is the method Zoom uses to deliver events to your Bot Endpoint URL.

The guide's advice is to test the endpoint with a POST request or through Zoom itself. For the POST route, it gives this curl command:

```bash
WEBHOOK_BASE_URL="http://YOUR_DEV_HOST:4000"

curl -X POST "$WEBHOOK_BASE_URL/webhook" \
  -H "Content-Type: application/json" \
  -d '{"event":"test"}'
```

Expect "Invalid webhook signature" in reply, because the manual request fails signature verification by design.